**Desktop app polling for a login result**

*Our desktop app shows a Sign in with Claude link, then waits until our server reports that somebody finished signing in. The link works from any computer, which seemed handy. Any problem?*

Yes, it's a security problem. When an app waits for the result of the sign-in, the sign-in must be completed on the device that runs that app. Otherwise, someone else can be signed in as your user.

The rule covers any app that waits this way, including desktop, mobile, and CLI apps. Change your design so that the user finishes on the same computer where your desktop app is running, and stop accepting a completion from another machine. Sign in with Claude is a beta service, and its behavior can change.